**The Claude Code install script as the fix for `Raw mode is not supported`**

The Claude Code install script runs the latest release's `install` command even when asked to install an older version, so rerunning it gets past `Raw mode is not supported`. The rerun doesn't help if the organization's startup configuration waits for the settings fetch, as it does when `forceRemoteSettingsRefresh` is set. On macOS or Linux, run:

```bash
curl -fsSL https://claude.ai/install.sh | bash
```

In Windows PowerShell, run:

```powershell
irm https://claude.ai/install.ps1 | iex
```

Afterwards, `claude --version` prints the version that was installed.